# Troubleshooting `ultracode` in Claude Code

In Claude Code, `ultracode` is both a prompt keyword that asks Claude to write a dynamic workflow (a script that orchestrates many subagents) and a session setting controlled through `/effort`. Workflows are available on all paid plans, with Anthropic API access, and on Amazon Bedrock, Google Cloud's Agent Platform, and Microsoft Foundry. On Pro, they must be turned on from the Dynamic workflows row in `/config`.

## The word triggers a workflow you didn't want

Wrap the word in backticks as you type. This prompt is an ordinary file search:

```text
find every file that mentions `ultracode`
```

If the terminal has already highlighted the word, press Backspace right after it, or press `Alt+W`. On macOS the key is `Option+W`, with Option as Meta. To disable the trigger for all prompts, turn off **Ultracode keyword trigger** in `/config`.

## The keyword does nothing

Check how the prompt reached the session. The keyword starts a workflow only in a prompt you type yourself, in one of these places:

- the interactive prompt
- an IDE extension panel
- a Remote Control client
- an Agent SDK application that stamps your keyboard input's `origin` as `{ kind: "human" }`

It starts nothing from a prompt passed with `-p`, an Agent SDK prompt sent without the human stamp, a scheduled task prompt, or a webhook payload or pull request comment relayed into the conversation.

## `/effort ultracode off` returns `Invalid argument`

Check your Claude Code version. Before v2.1.284, this command failed with `Invalid argument`. In those versions `/effort ultracode` also set the session's effort level to `xhigh`, which explains an unexpected effort change on an older install.